**Continuing after the standalone science app closed**

People who relied on the separate Claude Science desktop app need a new place to work, because the standalone app has closed. Its replacement is inside Claude itself, where Claude Science (currently in beta, for paid plans) is available to turn on. Earlier work doesn't have to be abandoned: the page for adding it to Claude is claude.ai/move-claude-science.